# Why an Export of Claude Tag Credentials Is Not a Backup

An administrator plans to save every credential in a Claude Tag Bundle to a file, then recreate them later from that file. The plan recovers settings but not secrets, and the reasons lie in how the Claude Tag API shapes its responses.

**Getting the export.** The API is in beta (header value `experimental-claude-tag-2026-10-21`) and serves Claude Enterprise organizations only. Each call carries an Enterprise Admin API key and the Claude Tag API headers. Under `https://api.anthropic.com/v1/organizations/claude_tag/bundles/{bundle_id}`, `GET /credentials` yields a paginated list, and `GET /credentials/{credential_id}` yields a single credential.

**What the file holds.** The submitted fields come back, along with ones the API adds: `id` (it starts with `apc_`), `bundle_id`, a `type` of `bundle_credential`, the `read_only` flag that is `true` for read-only credentials, and RFC 3339 timestamps including `created_at` and `updated_at`.

**What the file lacks.** Every secret field is left out of `auth`. A `bearer` credential loses each header's `value`. A `basic` credential loses its `password` and also its `username`, which counts as a secret. A `gcp_service_account_key` credential loses `key`.

**What a restore needs.** Recreating a credential means `POST /credentials` with `display_name`, `allowed_hosts` and `auth`. The omitted secrets are required fields of their types, so the administrator has to supply them from elsewhere. Should the API refuse any field, it stores no part of that credential. The name must fit on one line, must not be blank and must not contain `sk-ant-`.

**The risk in deleting first.** `DELETE /credentials/{credential_id}` answers with the deleted ID in `bundle_credential_id`, not with the secret. Confirm that the secret is available before sending that request.